Only some of the platforms that offer Claude allow this pairing: Zero Data Retention with customer-owned storage on one side, and a particular Anthropic program on the other. An organization can't assume that the combination is available everywhere it runs Claude. The storage arrangement is Enterprise Frontier Safeguards (EFS, in beta), and the program that works with it on those platforms is the Cyber Verification Program.